After moving his design studio across the country, an owner still uses the calendar account he opened years ago. He is puzzled that an assistant would ask where he is when the calendar already has a zone set.

The chain-seams guide in Anthropic's Small Business plugin explains why the question matters. It tells Claude to establish the owner's time zone once and remember it, and to ask if the zone is not known. Claude must never infer the zone from the calendar's default, because that default is the zone the account was created in, not where the business is. The guide's own example is a business in Portland whose calendar defaults to `America/New_York`.

The studio owner answers once. The guide then has Claude keep that zone and convert into it when something is outward-facing or a meeting has attendees.